A 25% faster resolution of faults in assets, whether at a plant, a site or out in the field, is the figure Anthropic's customer story reports for IFS Nexus Black's use of Claude. The same story lists a second outcome for manufacturers: the company helps them shift away from reacting to breakdowns with repairs and toward predictive maintenance, which anticipates failures ahead of time.